**Claude won't press a Windows-key combination**

An operations assistant lets Claude Desktop work the screen and keyboard of her Windows PC through computer use. Her instructions tell it to press the Windows key with the number 2, and on other days the Windows key with Tab. After updating, she finds that these steps depend on a permission she has never granted.

The permission is called "Use system shortcuts". Claude Desktop v5.1231.0 (2026-11-10) changed computer use on Windows to need it before pressing the Windows key together with Tab, a number key or a symbol key. Both of her combinations fall under that rule. To keep the steps in her routine, she gives computer use the "Use system shortcuts" permission.